"Check the upgrade guide for that library," a programmer tells a coding assistant, without giving a link. The fetch comes back with `url_not_in_prior_context`, although the guide is public.

For security reasons, the web fetch tool on the Claude API opens only URLs that have already appeared in the conversation context. Three places qualify: user messages, results of client-side tools (tools the application runs), and earlier web search or web fetch results. The error means the address was not seen earlier, or was seen only in a source that the optional `url_sources` parameter excludes.

The programmer can paste the link, or the app can enable web search beside web fetch so that a search result supplies the address:

```python
client = anthropic.Anthropic()

response = client.messages.create(
    model="claude-opus-5-6",
    max_tokens=4096,
    messages=[{"role": "user", "content": "Read the README from the anthropics/anthropic-sdk-python repository"}],
    tools=[
        {"type": "web_search_20250305", "name": "web_search", "max_uses": 3},
        {"type": "web_fetch_20250910", "name": "web_fetch", "max_uses": 5},
    ],
)
```

This example uses the Python SDK.